**Q: We keep getting burned by vague specs handed to coding agents. In Harness Loop, who pins things down before code gets written, and what do they decide?**

That job belongs to the architect agent, the owner of stage 2 (technical design) in the Harness Loop plugin by Thinh Le. It is used before implementation to settle four things: the architecture, exact contracts, failure modes, and acceptance criteria written as checks. It also resolves project facts that are still unknown.

Contracts matter in the later stages of the loop. Builder agents in stage 3 work in parallel against the same contracts, and the reviewer agent in stage 4 examines the change set for contract fidelity. The matching stage 2 skill is harness-tech-design.